Tobias administers the Claude apps gateway for a logistics firm and uses it to hand out managed MCP servers to engineers. In one server's definition he left a `${...}` placeholder, expecting it to be filled in. The literal text was sent instead, and he learned of it only when developers reported trouble.

The gateway gained a way to catch this mistake earlier. In Claude Code 2.1.334 (December 1, 2026), the Claude apps gateway began warning at startup when a managed MCP server held a `${...}` placeholder that Claude Code would send as written, meaning with the placeholder text unchanged.

On that version, Tobias can read the gateway's startup output after he edits a managed MCP server. A warning there tells him that a placeholder would go out literally, so he can correct the definition before his engineers run into it.